**Where interactive connectors work**

Interactive connectors, which display a connected service's app inside a Claude conversation, are available in claude.ai on the web, in the Claude desktop app, and in Claude for iOS and Android. The app itself is built by each connector's developer. As a result, both what appears on screen and which actions are possible differ from one interactive connector to the next.